`bill_to: "user_profile"`, set in `billing_policy`, is the setting you use to bill a customer once they move from their own API key to Linked billing (Claude Platform OAuth, beta). It belongs to the second of three steps. First, link the customer and store their `connection_id`. Second, stop using their key and bill their requests as your app's operator service account with that setting. Third, delete the API key that you had stored and let the customer know that it's deleted.